**The install can't find the marketplace**

On a new laptop, Diego wants to set up automated testing for his Claude Code skills, the `SKILL.md` instruction files he wrote for a game studio's build process. He starts Claude Code in a terminal and tries to install the skill-creator plugin, which automates comparing results with and without a skill. The install fails:

```text
Marketplace "claude-plugins-official" not found
```

A marketplace is a catalog of plugins, and this message calls for adding the official one. Diego enters this at the Claude Code prompt:

```text
/plugin marketplace add anthropics/claude-plugins-official
```

Then he retries the install:

```text
/plugin install skill-creator@claude-plugins-official
```

The exact wording of the error matters. A message saying that the plugin was not found in the marketplace is a different problem, handled by refreshing the catalog with `/plugin marketplace update claude-plugins-official`.